An aquarium's developer files a ticket asking the infrastructure team for a TLS certificate so Claude Enterprise can reach the tank-sensor MCP server, and the team offers to sign it from a shared intermediate. That offer doesn't fit the MCP tunnel option "Your own server certificate".

The option needs a self-signed root certificate authority (CA) that meets the tunnel's CA certificate requirements, with `tls.crt` and `tls.key` issued directly from it and meeting the server certificate requirements. Using the domain shown on the tunnel's page, the certificate names one of these:

- the wildcard `*.<your-tunnel-domain>`
- each route's hostname, such as `docs.abc123.tunnel.anthropic.com`

Dedicate the CA to the tunnel. Anyone who holds a connect token, the credential the tunnel client uses, can impersonate your proxy if they can get a certificate for your tunnel domain from that CA.